Cash is tight at Hana's florist shop, and she wants one total showing whether her account can cover payday. She has no payroll provider connected and asks Claude to add a rough percentage for the company's share of taxes.

The payroll-prep skill in Anthropic's Small Business plugin tells Claude not to estimate employer taxes as a percentage of gross wages. An estimate of that kind looks precise but can be off by hundreds, exactly the margin that matters when an owner is deciding whether payroll clears. With no provider connected, the skill has Claude mark the taxes as not available, show gross wages, and say what the account must hold, as in its example:

```
Employer taxes   not available — no payroll provider connected
Gross wages      USD 9,840.00
You will need gross plus your usual employer share in the account by the 20th.
```